# How to make scripts and commands use your proxy in Claude Desktop on 3P

Several kinds of code run alongside Claude Desktop on 3P, and each learns about the proxy differently. Work through these steps when you deploy helper scripts or hooks.

1. **Learn what a marketplace helper receives.** A plugin marketplace's `credentialHelper` script is given `HTTPS_PROXY` and `HTTP_PROXY` resolved for the marketplace's host, unless the environment that starts Claude Desktop already sets proxy variables. Both are empty when the connection is direct. When a proxy is set, `NO_PROXY` contains `localhost`, `127.0.0.1` and `::1`.

2. **Check the token server's route.** Those variables apply to every host the script calls, although they were resolved for the marketplace alone. If the server that issues your token needs a different proxy, set that proxy inside the script.

3. **Look for SOCKS-only answers.** The helper gets no proxy variables if the marketplace host's proxies are all SOCKS proxies or if Claude Desktop can't resolve a proxy. SOCKS also affects the sandboxed shell, where task commands execute. On macOS and Windows the shell skips SOCKS proxies, so it connects directly to any host for which a PAC (proxy auto-configuration) script offers only SOCKS, and to all hosts when the OS settings name only a SOCKS proxy. For the shell, return a `PROXY` or `HTTPS` entry from the PAC script for each host that must be proxied, or pin a proxy from managed configuration.

4. **Confirm that hooks honor the variables.** The agent, the Claude Code engine that runs sessions, passes `HTTPS_PROXY`, `HTTP_PROXY` and `NO_PROXY` to the programs it launches on the device, hooks included. A program that ignores them connects directly whenever the network allows it.